**Why a workshop agent returns only canned data**

If an agent built in `anthropics/agent-sdk-workshop` keeps answering from the same fixed records, the cause is its tools: none of them contacts an outside system. Their data comes from static JSON files, because every tool in this Claude Agent SDK workshop is a mock. To get live results, pick one of the Python tool functions and replace its JSON lookup with a call to a real API. Each mock can be converted this way on its own.